**`/code-review` with no target**

`/code-review`, run in Claude Code with nothing after it, reviews your branch's commits that are ahead of the `origin` remote's default branch, together with your uncommitted changes to tracked files. Three situations can change which commits it covers: a branch stacked with Graphite or git-town, Claude Opus 5 at `medium` or `high` effort, and a fork with a remote named `upstream`. To review the whole branch, pass a target:

```text
/code-review main...my-feature
```